Kwame builds a writing assistant for a gardening publisher. He plans to fine-tune a language model and wants to try more than one training method before settling, so he needs to know which methods his tooling handles. The model training skill in the Hugging Face Skills plugin covers four: SFT, DPO, GRPO, and Reward Modeling. It is one of the plugin's 8 specialized skills, and the marketplace listing says training and fine-tuning use TRL with cloud GPU infrastructure from within Claude Code. Since all four methods sit under the same skill, Kwame can stay with one plugin while he compares them. To begin with SFT, he could use the example prompt from the listing:

```
Train a model on my dataset using SFT
```

He could also use /hugging-face-model-trainer, the command for fine-tuning LLMs on cloud GPUs.